**Q: My plan for Anthropic's computer-use-demo was one Playwright script to send the prompt and a second one later to collect the request logs. The logs stick around in the container, don't they?**

That plan won't capture them. The demo's `verify` skill in the claude-quickstarts repository notes that each Playwright run is a fresh Streamlit session, so the "HTTP Exchange Logs" tab contains only that run's requests. The log has to be captured in the same run that sent the prompt. The skill's `drive.py` script works that way: after the chat goes idle, it opens the tab in the same browser page and saves each exchange.

```python
page.get_by_role("tab", name="HTTP Exchange Logs").click()
```